A logistics dashboard written in Rust has Claude produce files for warehouse managers. The backend knows the ID of a file that Claude created, but the managers need it in a shared folder where they can open it.

The Files API covers this with a download call. In the Anthropic Rust SDK, `client.files().download(file_id)` fetches the file by its ID, and `save_to(path)` writes the result to disk.

```rust
client.files().download(file_id).await?.save_to(path).await?;
```

Both steps are async, which is why `.await?` appears twice in the chain. `file_id` is the ID of the file that Claude created, and `path` is the destination in the shared folder. Saving overwrites `path`, so the dashboard should choose that location itself instead of using the file's own name. The call needs no beta header.